Zero data retention (ZDR) eligibility for workload authorization grants (WAG) is listed as not eligible. WAG is the by-request Claude API beta in Claude Managed Agents that lets an agent call an OAuth-protected MCP server as itself. One exception exists: self-hosted Managed Agents under Legacy ZDR. Sessions in Managed Agents are stateful resources, and their transcripts persist until you delete them.